**My `read:plugins` key gets a 404 when I point a plugin archive download at a sibling organization. Am I doing something wrong?**

That key can't read another organization. On the Download Plugin Version Archive endpoint of Anthropic's Plugins API for Claude Enterprise, only a `read:org_audit` or `read:compliance_org_data` key created for all of a parent's linked organizations may name a different child organization in the `organization_id` query parameter. Every other key, including one with `read:plugins`, may pass only its own organization's ID, and any other organization returns a 404. A separate rule covers keys that have no organization of their own: they must pass `organization_id` on every request.